**Worker crashed while a Managed Agents session was paused. How does the new process learn what's owed?**

Find the latest `session.status_idle` event for the session. When you reconnect to a paused session in Claude Managed Agents (beta), `stop_reason.event_ids` on that event lists the tool calls to answer. A new stream delivers only events emitted after it opens, so read the history too; in Python that is `client.beta.sessions.events.list(session.id)`.

Two cautions apply. In a session with async tools, where the agent can continue while a call waits, the list can be incomplete, so also answer the calls in the history that still wait on you. And a call that the crashed worker already approved still shows `ask`, so look for its confirmation before sending another.